A family law clinic student has one free afternoon and fifteen suggested citations to check. Each carries a bracketed label, and she finds them cluttered. She would like a cleaner list and a sensible order to work in.

The labels give her the order. In the research-start skill of the legal-clinic plugin, from Anthropic's claude-for-legal repository, each suggested citation is tagged with where it came from, such as `[Westlaw]`, `[web search — verify]` or `[model knowledge — verify]`. According to the skill, citations tagged `verify` carry higher fabrication risk and should be checked first, so she begins with the web-search and model-knowledge items.

The cleaner list conflicts with the skill's instruction to Claude: "Never strip or collapse the tags." The stated reason is that the tags tell the student which leads are raw research and which are model guesses to verify against a primary source.